**The gitignore check in modernize-assess**

When the modernize-assess command of the code-modernization plugin turns up credentials in a legacy system, it first has Claude make sure `analysis/.gitignore` holds these two entries, creating the file or appending to it:

```
SECRETS.local.md
*.local.patch
```

In a git repo, Claude must also confirm that the ignore rule works before it writes any finding, using this command, where `$system` is the name of the system being assessed:

```
git check-ignore -q analysis/$system/SECRETS.local.md
```